Cost creep and route drift are the two rows in the break map of Anthropic's single-agent-loop-kit skill that have no task, and either can follow any change. Cost creep means the main agent's context fills with what a subagent kept to itself, or its prompt and tool list grow; it is watched through input tokens per task and the by-agent table in `compare.py`. Route drift means an edit to the main agent's prompt or tools sends unrelated tasks through an extra agent; it is read from "Paths that changed" in `compare.py`.